Caching was recently added to a tenant-handbook chatbot, and its developer wants to see cache-read spend separately from other token spend. Their current report only separates tokens from web search.

The cost endpoint of the Usage and Cost Analytics API (beta), `GET /v1/organizations/analytics/cost`, offers two splits that answer different questions. `group_by[]=cost_type` turns each row into one row for every cost type: `tokens`, `web_search`, `code_execution`, and `session_usage`. `group_by[]=token_type` divides just the token cost, with one row for every token type, such as `cache_read_input_tokens`. The developer needs the second, and can use both in Python:

```python
client = anthropic.Anthropic()

rows = client.beta.organization.analytics.cost.list(
    starting_at="2026-09-01T00:00:00Z",
    ending_at="2026-10-01T00:00:00Z",
    group_by=["cost_type", "token_type"],
)
```

Either split makes `requests` `null` on every row, and neither exists on the usage endpoint.